**Streaming chat UI here, built on the OpenAI SDK, with an output cap and stop strings. How much breaks if I try Claude?**

Little of that list. Claude's OpenAI SDK compatibility layer fully supports `stream`, `stream_options`, `max_tokens`, `max_completion_tokens` and `parallel_tool_calls`. The `model` field must carry a Claude model name. Check your `stop` values: all non-whitespace stop sequences work, so `"END"` is fine, but a whitespace-only sequence falls outside that support.

```python
import os
from openai import OpenAI

client = OpenAI(
    api_key=os.environ.get("ANTHROPIC_API_KEY"),
    base_url="https://api.anthropic.com/v1/",
)

response = client.chat.completions.create(
    model="claude-sonnet-5-6",
    messages=[{"role": "user", "content": "List three rivers, then write END."}],
    max_completion_tokens=4096,
    stream=True,
    stop="END",
)
```

This Python example uses a Developer API key from the Claude Console in place of an OpenAI key.